A sales engineer is preparing a demo in which a colleague plays a shopper and he plays support. The shopper's page currently shows two codes, one written by the backend before the session started and one that arrived afterward, and he is unsure which to read out.

For Zoom Cobrowse SDK customer/agent demos, the `zoom-cobrowse-sdk` skill in the Zoom plugin for Claude gives a rule it marks as critical: treat the PIN from the customer SDK event `pincode_updated` as the only user-facing PIN. The interface should show one clearly labeled value, for example "Support PIN", and the agent should join with that same PIN. Provisional or debug PINs from backend pre-start records must not be exposed to users. He removes the backend code from the page and displays only the `pincode_updated` value, since ignoring these rules often makes the agent desk fail.